# How to check a Claude Code gateway and self-hosted runners when moving to 2.1.334

These steps use features that Claude Code 2.1.334 added on December 1, 2026, for people who operate a gateway or self-hosted environments.

**1. Validate the gateway config.** The release added a check that reads a config file and does not start the gateway:

```
claude gateway --config <file> --check config
```

A real start also became more informative, because it reports a bad managed policy before it connects to Postgres.

**2. Review pricing overrides.** The gateway's `pricing.overrides` gained three keys: `cache_write_5m`, `cache_write_1h` and `long_prompt`. The matching additions to `modelPricing` are spelled in camel case: `cacheWrite5m`, `cacheWrite1h` and, for Haiku 5.5, `longPrompt`. Nothing has to be rewritten at upgrade time, since the old keys still work.

**3. Set the orchestrator's health host.** The self-hosted runner's orchestrator gained a flag for its health and metrics pages:

```
--health-host 127.0.0.1
```

**4. Look for outdated runners.** In Claude Code on the web, open the admin details of the self-hosted environment. When some runners are too old for a model, a warning appears there that names the model and the minimum Claude Code version.

**5. Identify where a session is running.** Run `/status` in one of your sessions on a self-hosted environment. Since this release it lists the names and IDs of the environment and the machine, and each ID has a copy button.